"Context limits" is one of the free model limitations described in the Zoom plugin's RTMS AI integration guide, found in anthropics/knowledge-work-plugins. It applies to free models used through OpenRouter, which the guide names as Gemma, Qwen and DeepSeek. The stated impact is that long transcripts may fail. The suggested solution has two parts: chunk the transcripts, meaning split them into smaller pieces, and summarize incrementally.